A neuroscience technician has months of analyses sitting in a research app from Anthropic that he installed on his workstation. After hearing that the same tools are now reachable inside Claude, he starts planning to rebuild each analysis by hand.

He can bring that work over instead. The program on his workstation is the standalone Claude Science desktop app, and access to Claude Science (beta) is moving from that app into Claude at claude.ai/science. For people who used the standalone app before, the Claude Science migration FAQs explain how to carry existing work across, so he should read those before recreating anything.

Claude Science is rolling out on Pro, Max, Ultra, Team, and Enterprise plans. If his lab uses Team or Enterprise, an Owner or Primary Owner needs to turn it on in Organization settings > Claude Science.